**Worked example: a listing with variants and a missing figure**

Suppose a store connects the merchant agent from Anthropic's anthropics/commerce-agents repository to a catalog in which one shirt is sold in three sizes. The `merchant_agent` package (`merchant-agent/core`) handles the case as follows.

The shirt is a family listing. In `types.py`, a family has `options` and `variants`, so size is the option and each of the three sizes is a variant. Every variant carries `option_values` and `variant_of`. When the listing appears in a tool result, `serialization.py` builds the payload as a listing record with variant rows. That module also produces the search header, pricing context and alerts payloads.

A staff member then asks to restock the shirt. The options hold in `gates.py` applies: a family listing is priced and restocked per variant, so the restock is made size by size. The same file holds listing and campaign provenance, the apply and discard gates, and the staging reminder's text. The preview of the change comes from `enrichment.py`, which builds it from the staged record.

Finally, the staff member asks for a figure that the store cannot supply. In snapshots and series, such a figure is `None` with a `note`. Alongside those types, `types.py` defines `DataLimitation`, alerts, issues, pricing context, campaigns, drafts, `StagedChange`, `MerchantSessionContext` and `MerchantSessionState`.

Both situations, listings with variants and figures that the platform cannot supply, are covered for backend authors in `docs/backends.md`.